`web_fetch` and `web_search` are the two web tools in the built-in toolset of Claude Managed Agents, `agent_toolset_20260401` (beta `managed-agents-2026-04-01`). Each is configured as a separate tool under its own name. Disabling both therefore needs two objects in `configs`, the toolset entry's array of per-tool settings:

```json
"configs": [
  { "name": "web_fetch", "enabled": false },
  { "name": "web_search", "enabled": false }
]
```